Scott Dietzen, co-founder at Augment Code, explained the company's design goal in Anthropic's case study about its use of Claude on Google Cloud. "Building an AI that's a novice with your software isn't valuable," he said. "We wanted to create an AI that becomes an expert in your codebase." Augment builds AI-powered software development tools for teams working with enterprise systems.